The history fetch is the step of the consolidation pattern that fills the gap after a Claude Managed Agents (beta) stream drops. Consolidation means reopening the stream, listing past events and deduplicating by event ID. In the Python SDK the fetch is:

```python
history = client.beta.sessions.events.list(
    session_id=session_id,
)
```

It returns any buffered (finished) events emitted during the outage. It cannot return the live-preview events `event_start` or `event_delta`, which exist only on the live SSE stream and are never persisted in `GET /v1/sessions/{id}/events` or any thread's event history.